**Q: I assumed the weekly memo in the Research Desk workshop fans out one filing analyst per ticker, the way the head of research does in chat. Is that how it works?**

It doesn't. In the Research Desk workshop (`research-desk` in Anthropic's `anthropics/cwc-workshops`, built on Claude Managed Agents), the head of research dispatches analysts through a custom tool, `dispatch_analysts`, and the app's server-side orchestrator answers that tool call with the results. Scheduled deployment runs have no orchestrator answering custom tool calls. For that reason the weekly memo agent works directly from the desk's memory store and from EDGAR, the SEC filings system, rather than dispatching analysts.